A junior analyst is about to type "build me a model for this software deal" and suspects that one line won't tell anyone much. His partners meet soon and have particular worries about growth.

When asking Claude for a financial model, the prompt should describe the investment opportunity and what the partners need to see. It should be specific about three things: the deal parameters, the key questions and the timeline.

Claude Academy's "Build financial models" use case shows the level of detail for deal parameters, where ARR means annual recurring revenue:

```
Deal structure: $75M growth equity stake at 3.6x ARR entry, exit at 7.0x in year 5. Current metrics are $50M ARR growing 35% with 18% EBITDA margin.
```

Its key questions are equally concrete, for example: "How do returns look if growth slows to 25% or 20%?" The analyst should state his timeline just as plainly.